Credentials for non-HTTP transports are in scope for the Model Context Protocol (MCP) Authorization Interest Group. MCP authorization is currently specified at the HTTP transport level, so the group looks at patterns for stdio, WebSocket, and future transports where the HTTP authorization spec does not directly apply. The Transports WG (Working Group) is a related group, since changes to transports affect where credentials are carried.